# Troubleshooting: the Salesforce plugin in Claude Desktop

**A user has the plugin's skills but no Salesforce tools.**
Look at the managed MCP server entry first, either on the **Connectors** page under **Desktop 3P** in the Enterprise Admin Console or in the `managedMcpServers` key of the managed configuration. When no such entry exists, the skills arrive and the tools don't. The entry's name must be `salesforce`, character for character: the plugin declares an MCP server under that name, and the name is what Claude Desktop uses to match the organization's entry to it and connect with the organization's client ID.

If the entry is right, confirm that the user did both halves of the user setup. Installing is the first half: open **Plugins**, select the Salesforce plugin in the section named after the marketplace, and click **Add**. Connecting is the second: go back to **Plugins**, click **Add** next to **salesforce** under **From your organization**, and complete the Salesforce sign-in in the browser.

**A device can't fetch the Salesforce marketplace.**
Check the app version. On releases of Claude Desktop earlier than 20.12914.0, the device needs Git installed in order to fetch the marketplace.

**A device sits behind a restrictive firewall.**
Whatever the Claude Desktop version, outbound HTTPS must be open to three destinations:

- `github.com`
- `api.salesforce.com`
- the Salesforce login host that your organization uses

Compare the firewall's allowlist against all three.